**Q: Our sandbox has no code for magnifying part of the screen. Is that a blocker for adopting Claude's `computer_toolset_20260801`?**

It isn't, provided you turn the action off explicitly. The defaults flipped between versions: on `computer_20251124`, `enable_zoom` defaults to `false`, so an entry that never mentions it has zoom off. The toolset starts with its `zoom` member enabled.

To keep the behavior you have today, disable the member through `configs`:

```json
{
  "type": "computer_toolset_20260801",
  "configs": {
    "zoom": { "enabled": false }
  }
}
```

Don't carry over `enable_zoom`, because the toolset rejects that field. If you later drop `configs` altogether, Claude is allowed to zoom, and your application then has to implement the action.